**Our chat app queues messages that arrive while the agent is busy with tools. What condition should release the queue?**

Release it on the first Claude Messages API response whose `stop_reason` is neither `tool_use` nor `pause_turn`. Until then the turn is unfinished: a server tool such as web search may still be waiting to run, and extra content after your `tool_result` blocks would end the turn and trigger a 400 `invalid_request_error`. Keep continuing the loop, then append the queued input as a new user message in the same `messages` list. In Python:

```python
if response.stop_reason not in ("tool_use", "pause_turn"):
    messages.append({"role": "assistant", "content": response.content})
    messages.append({"role": "user", "content": "Also compare last year's figures"})
```

Requests that enable Resumable Messages (beta) follow that feature's own steps for `tool_use` and `pause_turn`.